Gabriel manages a restaurant and has never set up a software integration. He keeps menus and supplier price sheets in cloud storage and wants Claude to work with them, but he worries that he will need to write code or learn special commands.

Getting started with the Dropbox plugin for Claude takes four steps. First, Gabriel installs the plugin, which has an "Add to Claude" button on its page in the Claude plugin marketplace. Second, he completes Dropbox OAuth when prompted; OAuth is the sign-in process that authorizes the connection to his Dropbox account. Third, he reviews the requested permissions. After that, he makes requests in plain language. The listing shows what one looks like: "Find the Q4 planning deck in Dropbox." Gabriel can phrase a request about his autumn menu the same way.